A developer studying how an advisor tool labels missing data hits an edge case. A platform read succeeded overall, but one request inside it failed, and a field never arrived.

Anthropic's `alts-brief` skill, in the Claude for Financial Advisors plugin, holds that an error is not an answer about the field, since it says nothing about whether the platform holds it. A field kept from a read by an error is marked "— pending [source]", meaning nothing has answered yet. This applies in an `OK` read as in a `PARTIAL` one, and the line under the table quotes the error in the platform's own words.

The rule covers only fields that no answer covered. A field a source already answered without stays "not available" even if a later follow-up call errors or is refused, so no field gets both markers.